Vega is a security platform with a Claude Compliance API integration that works on the activity feed, the stream of audit events that the API exposes for an organization. Vega ingests that feed and normalizes it to a common security schema. A team can then search Claude audit events, run detections on them, raise alerts, and investigate, all next to the rest of its security telemetry. The Compliance API is available to Claude Enterprise plans and Claude Platform customers.